**The advisor model: its prompt, tools and output**

In the advisor tool, a beta feature of Claude Platform, the advisor model operates under a system prompt of its own that Anthropic supplies. It has no tools and no context management. Your system prompt and tool definitions reach it as part of the transcript it reads. What travels back to the executor model, the one carrying out the task, is the advice text alone. The advisor's thinking is not passed to the executor.